Nothing has crashed at a jewelry repair chain. After a rollout, the new pod that should carry Claude's requests to the work-order server shows `Running`, but it never turns Ready.

On a Helm install of a Claude Enterprise MCP tunnel, `Running` and not Ready calls for two checks, and both are needed. First, find out why the tunnel client never connects by running its `doctor` diagnostic in that pod:

```bash
kubectl -n mcp-tunnel exec <pod> -c tunnel-client -- \
  /tunnel-client doctor --config /etc/tunnel-client/config/tunnel-client-config.yaml
```

Fix any check that fails. Second, check whether the tunnel is at capacity. `doctor` can't settle that question, because it passes even when the tunnel is at capacity. Treat the stalled rollout as urgent, since the old pods serve only until they restart.